Analysts at Helen's company reach Claude through Azure AI Foundry in a third-party (3P) deployment of Claude Desktop. Since the identity team enabled a Conditional Access policy that requires a compliant device, their sign-ins have been blocked, even on company laptops.

Helen, the desktop administrator, should set `inferenceFoundryAuthFlow` to `broker`. Claude Desktop v1.24012.0 (2026-07-21) added that option for 3P deployments. It signs in to Azure AI Foundry through the operating system's native account broker on Windows, or through Company Portal on macOS. Going through those components lets sign-in satisfy Conditional Access policies that require a compliant device.

The `broker` option works on Windows and macOS only, so Helen should not plan on it for computers that run any other operating system.